Two MCP servers sit in Tomás's Claude Code setup: the old `reports` server and its replacement, `reports__v2`. He wants his migration helper to stay away from the old one, so he blocked `mcp__reports` for it. Now the helper can't reach the new server either.

The cause is how the `disallowedTools` field of a Claude Code subagent matches names. That field removes tools from a subagent, and the entries `mcp__reports` and `mcp__reports__*` withhold a server called `reports`. Tool names from `reports__v2` also start with `mcp__reports__`, so either entry strips them too.

To withhold only the old server, Tomás names its tools one by one:

```yaml
---
name: migration-helper
description: Moves queries to the new reporting server
disallowedTools: mcp__reports__run_query
---
```

He adds each further `reports` tool to the list the same way, and the `reports__v2` tools remain available.